The combined Claude Fable and Claude Mythos system cards each give detailed documentation for the Fable model and the Mythos model of one version. Claude Fable 5.2 and Claude Mythos 5.2 are covered at https://www.anthropic.com/document/claude-fable-5-2-mythos-5-2-system-card. Claude Fable 5.1 and Claude Mythos 5.1 are covered at https://www.anthropic.com/claude-fable-5-1-mythos-5-1-system-card, and Claude Fable 5 and Claude Mythos 5 at https://www.anthropic.com/claude-fable-5-mythos-5-system-card.